Priya, a platform engineer, keeps her company's Anthropic setup in Terraform. A colleague has already created a skill, and she wants her configuration to read its details. The Anthropic Terraform provider, which manages an Anthropic organization and Claude Managed Agents resources as code, includes a data source for reading a Skill: `anthropic_beta_skill`. It has three arguments, all optional: `skill_id` identifies the skill, `find_one_by` filters skills by source, and `betas` adds values to the `anthropic-beta` header.

She declares the provider with `source = "anthropics/anthropic"`, its only official source address, and runs `terraform init` to install it from the Terraform Registry. Then she adds the lookup:

```hcl
data "anthropic_beta_skill" "reports" {
  skill_id = var.skill_id
}
```

The provider is in public beta, and Anthropic warns that breaking changes may require updates to her configuration.